**Noticing when Anthropic changes how it handles data**

An AI use policy for Claude should be reviewed ahead of schedule when Anthropic's data handling changes, so admins on Team and Enterprise plans need a way to find out. In-product notifications and the Help Center release notes are two things to follow. For the documents themselves, the Privacy Center and the Commercial Terms are worth watching, and an admin can subscribe by clicking Subscribe to updates on the Anthropic Trust Center.